"Allow sign-in from the Claude add-in" is the Enterprise Admin Console switch that lets members sign in to an organization from Claude for Microsoft 365. It is off by default. To enable it, an admin switches to the organization on claude.ai and opens Organization settings, Products, Office Agents. After turning on the switch, an admin whose provider is Bedrock also fills in "IAM role for the Microsoft 365 add-in". Selecting "Save changes" completes the step.